**Hi! A colleague says the worker's shell needs special environment settings baked into our image. We self-host Claude Managed Agents and build on Alpine. What exactly goes in, and where?**

Four variables: `histchars`, `HISTFILE`, `INPUTRC`, and `TERMINFO`. Add these lines to the Dockerfile ahead of any `USER` line:

```dockerfile
ENV histchars=
RUN printf '\nset disable-completion on\n' >> /etc/inputrc
ENV INPUTRC=/etc/inputrc TERMINFO=/etc/terminfo HISTFILE=/dev/null
RUN test -r /etc/terminfo/d/dumb
```

The empty `histchars` stops the shell from reading `!` as a history reference. `INPUTRC` names a file that disables completion, which would otherwise swallow tab characters in commands. `HISTFILE=/dev/null` means that no history file is read or written. `TERMINFO` locates a terminal description, and `/etc/terminfo` is the correct path for Alpine with `bash` installed. Other base images use a different directory.